# Comparing the Report Commands in the Arfiti Plugin

The Arfiti plugin in the Claude marketplace includes four slash commands that present financial reports produced by the server. They differ in what accompanies the report and in whether a formatter script is used.

| Command | Report presented | Check shown | Optional element | Formatter |
|---|---|---|---|---|
| `/aged-payables` | AP aging | certification | days payables outstanding | `format_aging.py` |
| `/aged-receivables` | AR aging | certification | days sales outstanding | `format_aging.py` |
| `/balance-sheet` | balance sheet | reconciliation verdict | comparison | `format_balance_sheet.py` |
| `/cash-flow` | cash flow statement | reconciliation verdict | none listed | no formatter |

AP stands for accounts payable, the money owed to vendors, and AR stands for accounts receivable, the money owed by customers. An aging report groups those balances by how old they are.

The two aging commands share one script and one threshold: "overdue" means 1+ days. Both show credits, and both give their optional days-outstanding figure over the real period. Beyond that they diverge. `/aged-payables` shows the overdue vendors and the amounts coming due, whereas `/aged-receivables` shows overdue figures and adds labelled example follow-up.

The two statement commands each include a bridge alongside the reconciliation verdict. For `/balance-sheet` it is an earnings bridge, and the command also gives labelled liquidity ratios. For `/cash-flow` it is a bridge from opening cash to closing cash.

Of these four, `/cash-flow` is the only one without a formatter. Its rows and totals appear exactly as the server returned them.